A member of a Claude Enterprise organization might get one of Anthropic's feature, tip, or offer emails even after an Owner has switched them off. That can happen because the change needs time to take effect. A delay is possible in the other direction too: the switch immediately displays as on when re-enabled, while the actual change may lag behind. Both delays are documented behavior of the "Email updates from Anthropic" setting.